When Claude composes a lesson with the `k12-lesson-plan-creation` skill from anthropics/k12-teacher-skills, it chooses each element by the nature of the content, not by its appearance. Space for writing becomes an `answer_box`. A grid for students to complete becomes a `fill_table`, and parallel items become `cards`. Tasks, notes, supports and the standard go in a `callout`. Blocks that must stay together go in a `group`, and the start of a new page is a `page_break`. These are block types of the skill's `lesson.json` file, which inventory content and do not prescribe a layout.